**Q: I'm about to draft my first protocol with Anthropic's clinical-trial-protocol skill. I assume the sample size it writes still needs a statistician to look at it before we start. Is that right?**

Yes, and the skill from anthropics/life-sciences tells Claude to put that in the protocol. Section 9.2 carries this disclaimer: "Sample size calculations are preliminary and subject to biostatistician review and validation prior to study initiation. Final sample size may be adjusted based on updated assumptions or regulatory feedback."

The same paragraph justifies the assumptions behind the number. Claude is told to cite the similar trials that informed them, each with its NCT number and citation, and to name the software used for the calculation, such as nQuery, PASS, R or SAS PROC POWER.